**Questions and answers on OpusClip's use of Claude Code**

These answers draw on Anthropic's case study of OpusClip, an AI video clipping company.

*Who built the revenue team's tools?*
The go-to-market (GTM) team did, without receiving them from engineering. Franz-Josef Schrepf, who leads enterprise revenue and partnerships and had never written production code, said he was building workflows in daily use after a few weeks. Blake Umlauf went from BDR (business development representative) to GTM Engineer, and Revenue Operations manager Patrick Donnelly automated renewal prep before turning to customer health scoring and pipeline automation.

*How does a new workflow begin?*
It begins with unstructured material such as screenshots, CSVs and text files dragged into Claude Code. After the output is validated, the process becomes a Claude Code skill in a shared GitHub repo. Since a skill includes its own instructions, running it also teaches it, and the team writes no separate training doc.

*What happens when someone runs `/renewal-analysis`?*
Claude Code displays a checklist asking for three uploads: a contract PDF, an admin dashboard screenshot and a user export CSV. Within minutes it returns a structured renewal brief covering a health scorecard, risk assessment, pricing options and call prep scripts.

*Did the model version matter?*
Yes. Moving from Claude Opus 4.5 to Claude Opus 4.6 gave the team a larger context window, so one session can take several call transcripts and data exports.

*What comes out of call analysis?*
Feature requests are mapped automatically to Linear tickets with exact customer quotes and deal sizes. Product marketing gets competitive intelligence, and BDRs get ideal customer profile patterns. Schrepf said he receives the top 10 decisions he needs to make that week, topics for 1-on-1s and cross-functional updates.